**Finding where a skill came from in a Claude Code mod**

A mod that changes skill text may want to treat skills differently depending on their origin, for example acting only on those from one plugin. On Claude Code v2.1.299 or later, the event object gives a hook (a JavaScript event handler) that information while it handles `skill.prompt`: the plugin is in `e.pluginName` and the file is in `e.path`.

```javascript
on('skill.prompt', async ($, e, next) => {
  if (e.pluginName === 'my-mod') $.ui.log('Using one of my skills')
  return next(e)
})
```